A 3D-print farm's scheduling agent on Claude Haiku 5.5 asks to slice a model file, and slicing is slow. While waiting, the harness notices that the history is long and uses the idle time to summarize it and strip old reasoning, including from the turn that requested the slice.

That moment is off limits. Claude Haiku 5.5 has preserved thinking, the Claude API check that ties each `thinking` block to the conversation that produced it, and under it compaction must never happen in the middle of a tool round. A round is open while an assistant turn's `tool_use` is still waiting on its `tool_result`. That turn goes back to the API with its thinking intact.

The harness should note that compaction is due, send the slicer's `tool_result` along with the untouched assistant turn, and compact once no tool round is open.